While testing a bicycle-fitting advisor on Claude Haiku 4.5, a developer assumes that reasoning about a rider's leg length in turn two is still available in turn six. The requests contain no settings about earlier reasoning.

The assumption is wrong for this model. When a request doesn't include the `clear_thinking_20251015` strategy, Claude Haiku 4.5 and earlier keep thinking only for the turn in progress. Claude Sonnet 4.5 and earlier and Claude Opus 4.1 and earlier have that same default.

Thinking block clearing, the context editing strategy named `clear_thinking_20251015`, overrides the default on models that support context editing, which include `claude-haiku-4-5-20251001`. The developer adds the strategy to the request, sets `keep` to preserve the earlier `thinking` blocks the advisor needs, and sends the beta header `context-management-2025-06-27`, because context editing is in beta.